Claude Code's security tools run in addition to an organization's current scanners, according to Anthropic's article "The path to an AI-native SDLC" (December 17, 2026). If a team can't use Anthropic's managed products, the article says the practices still apply. The team can run the open-source security review GitHub Action itself, as well as this command:

```
/security-review
```